A `query()` that ends with a `TypeError` after an upgrade of the Claude Agent SDK for TypeScript may have been given a control message as input. Release 0.3.346 made prompt streams and the `Query.streamInput()` method reject control messages in this way. If the symptom is a process warning and a dropped item instead, the item was an `update_environment_variables` entry, which that release chose to skip rather than treat as fatal.